**Is a second tunnel required for a second server?**

No. A Claude Enterprise MCP tunnel that is already running can carry additional MCP servers. Two things make a server available: a route on the tunnel stack and a custom connector, which someone with the Owner or Primary Owner role creates in claude.ai. A server that was routed earlier skips straight to the connector. Count your routes before adding one, because a tunnel client with more than 100 fails to connect and every route stops working, including the old ones. One route is the stack's minimum.